A scientist with about 3 hours to spend and a wish for structured training in working with AI can take a 40-lesson program from Claude Academy. Its aim is an AI-fluent approach to the learner's own work, and no completion badge is awarded at the end. The program, which is in beta, is called AI Fluency for Scientists.